**Having a diagnosis underway before anyone asks**

With a monitoring connection like PagerDuty or Datadog available to a Slack channel, Claude can compare the alerting dashboard to its previous state at regular intervals and write up an initial diagnosis of new alerts. Checks that find no change produce no post.

```text
@Claude every three hours, check the alerting dashboard against its last state. For anything new, post when it started, what changed around then, and what to look at first.
```

The interval can't be shorter than one hour. Claude Tag offers this as its alert investigation routine.